**I've just built my first MCP server and it compiles to `build/index.js`. How do I point the Inspector at it? Do I have to set it up in the UI every time?**

No. You can hand the command straight to the MCP Inspector when you launch its web client, and it starts with that program as an ad-hoc stdio server. There are a few ways to launch, depending on where your servers come from:

```bash
# start it, then add servers in the UI
npx @modelcontextprotocol/inspector

# start with an ad-hoc stdio server
npx @modelcontextprotocol/inspector node build/index.js

# start with a catalog file of servers
npx @modelcontextprotocol/inspector --catalog ./mcp.json
```

For your case, the second line is the one to use. If you keep your servers in a catalog file such as `./mcp.json`, launch with `--catalog` instead.